**Session-local updates to tools and MCP servers**

A session-local update in Claude Managed Agents (beta) changes `agent.tools` or `agent.mcp_servers` for one session, partway through its life. Permission policies and per-tool web settings, domain filters among them, can be changed this way. No new agent version is created, and the underlying agent keeps its configuration. Two conditions apply: the session's status must be `idle`, meaning that the agent is waiting for input, and no workflow run may be open.